**Q: Camera on/off button in a Zoom Video SDK React app: what do I call, and can I choose a frame rate?**

The hook you want is `useVideoState()` in `@zoom/videosdk-react`, which manages video capture state. It returns `isVideoOn`, `toggleVideo` and `setVideo`. Use `toggleVideo` to switch video on or off, and `setVideo` when you want to state the value explicitly. Both take an `fps` option, and the Zoom plugin's React Hooks reference shows 30 with the first and 15 with the second:

```tsx
const { isVideoOn, toggleVideo, setVideo } = useVideoState();

// Toggle video on/off
<button onClick={() => toggleVideo({ fps: 30 })}>
  {isVideoOn ? 'Turn Off Video' : 'Turn On Video'}
</button>

// Set video state explicitly
<button onClick={() => setVideo(true, { fps: 15 })}>
  Enable Video
</button>
```